Only the people in a platform's organization who need it to check customer eligibility may be shown the list Anthropic provides for Enterprise Frontier Safeguards (EFS) onboarding. Checking eligibility is also the sole permitted use. A colleague with no part in that work, or anyone outside the organization, falls beyond the allowed audience. Both restrictions exist because the platform's Agreement with Anthropic makes the EFS eligibility list confidential.